An economics lecturer preparing a class on prediction markets wanted real activity to discuss with students: which questions were open, which were busiest, who traded them and what had recently settled.

Coinversa Pulse, a Claude marketplace plugin built on Hyperliquid data, covers HIP-4 prediction and outcome markets, and its listing shows twelve tools with the `hip4_` prefix. They are `hip4_cross_product_overlap`, `hip4_daily_volume`, `hip4_most_active`, `hip4_outcome`, `hip4_outcome_recent_trades`, `hip4_outcome_summary`, `hip4_outcomes`, `hip4_perp_position_context`, `hip4_questions`, `hip4_recent_settlements`, `hip4_top_traders` and `hip4_trader_outcomes`. Several names matched her agenda, among them `hip4_questions`, `hip4_most_active` and `hip4_recent_settlements`. Like all Coinversa Pulse tools they are read-only, and connecting the plugin requires signing in to a free Coinversa account.